A tester on a team building a Mac app for virtual book clubs is drafting checks for the moment a user hangs up. She needs to know what the app is supposed to do at that point so she can verify each item.

For Zoom Video SDK apps, the answer appears in the macOS Lifecycle Workflow of the Zoom plugin, a partner-built Claude plugin in Anthropic's knowledge-work-plugins repository. The sixth and last step of its operational sequence is: "Stop media and release resources on leave." The flowchart ends with two stages that name what gets cleaned up:

```mermaid
flowchart TD
  G[Leave session] --> H[Cleanup windows and SDK resources]
```

Her checklist follows from that: when the user leaves the session, media stops, the app's windows are cleaned up, and SDK resources are released.